**Q: Data handling status of Claude web search over `/v1/messages`? Short version, caveats included, please.**

A `/v1/messages` request with a `web_search` tool is eligible for HIPAA readiness and eligible for zero data retention (ZDR). Real-time web search results are returned in the API response.

Two caveats apply. For ZDR, restrictions apply to Covered Models. And the tool version changes the answer: `web_search_20260209` and later versions, which include `web_search_20260318`, are by default not eligible for Legacy ZDR, EFS ZDR or HIPAA readiness. The cause is dynamic filtering, in which Claude runs code to filter search results before they enter its context window. Setting `"allowed_callers": ["direct"]` on the tool turns dynamic filtering off.